**I have a few widgets that Claude built for my iPhone. Do I have to remove one and start over to swap it or resize it? Also, do they work anywhere besides the Home Screen?**

There's no need to remove anything. To display a different custom Claude widget in the same spot, touch and hold it, tap "Edit Widget," and choose another. To resize, touch and hold the widget and tap a size; extra large needs an iPhone with iOS 27. Beyond the Home Screen, a small widget can also show in StandBy, in CarPlay, and on an iPad Lock Screen. These Claude for iOS widgets are in beta on Pro, Max, and Ultra plans.